After a request has been converted from Text Completions to Messages in the `anthropic` Python SDK, two questions remain about the response: where is the output, and why did it end? The output, previously `completion.completion`, is collected from the `"text"` blocks of `message.content`. The reason is still in `stop_reason`. Checks for `"max_tokens"` or `"stop_sequence"` keep working, while an ordinary finish now appears as `"end_turn"`.

```python
print("".join(block.text for block in message.content if block.type == "text"))
if message.stop_reason == "end_turn":
    print("finished normally")
```